A search tool returns a long article, and the developer considers pasting it into a `role: "system"` entry in `messages` so that it gets more weight. Claude Messages API applications should not do this. Relayed input is suitable for a mid-conversation system message only when its author is the end user of that same conversation, and only on models other than Claude Sonnet 5.5 and Claude Haiku 5.5. An article, a command's output, or any other text from a third party is returned to Claude inside `tool_result` blocks.